# Worked Example: Tracing Two Missing-Feature Reports in a Zoom Meeting SDK for Web App

Suppose a developer receives two reports and consults the browser-support reference in the Zoom plugin for Claude (`partner-built/zoom-plugin` in anthropics/knowledge-work-plugins).

**Report one.** A participant on desktop Firefox says that Stay Awake does nothing. Stay Awake is an SDK feature that uses the browser's WakeLock API, and the reference lists its absence as a known Firefox limitation. Two more limitations sit beside it: Firefox has no tab audio sharing, and it has no WebRTC video because it uses a different implementation. The report describes expected behavior.

**Report two.** A participant on an Android phone cannot edit the whiteboard. This is also documented. Mobile browsers on iOS and Android lack whiteboard editing, along with screen share sending, virtual backgrounds, Stay Awake and remote control.

**Gathering diagnostics.** To see what each browser exposes, the developer adds the reference's tests for WebRTC and WakeLock:

```javascript
// Check WebRTC support
const hasWebRTC = !!(window.RTCPeerConnection || 
                     window.webkitRTCPeerConnection || 
                     window.mozRTCPeerConnection);

// Check WakeLock support (Stay Awake)
const hasWakeLock = 'wakeLock' in navigator;
```

The first expression yields a boolean that is true if any of the three peer connection names exists on `window`. The second asks whether `navigator` has a `wakeLock` property.

If the part of the app in question uses Client View, one of the SDK's two views (the other is Component View), the developer can log the SDK's own compatibility result as well. In Client View the method belongs to `ZoomMtg`, and the field to read is `browserInfo`:

```javascript
const requirements = ZoomMtg.checkSystemRequirements();
console.log('Browser compatible:', requirements.browserInfo);
```